**Worked example: a Monday channel readout as a Claude scheduled task**

A growth team reviews channel performance every week. Work on a fixed rhythm like this, or a monthly campaign report, can run in Claude as a scheduled task. This example assumes connectors, which give Claude access to a team's tools, for HubSpot, Amplitude and Google Drive.

**The task description**

> Compare last week's email, paid, and organic numbers in HubSpot and Amplitude with the week before, using metric-definitions.md in the Marketing folder in Drive. Make slides for the growth meeting, label each number with the report it came from, and say what the data can't explain. Do not post or send anything.

The schedule is every Monday at 8:00 AM.

**Adapting it**

`metric-definitions.md` and the Marketing folder are example names. Replace them with a folder and file that Claude can open through your own connectors.

**Creating it**

1. Give Claude the description and say how often it should run.
2. Read through what Claude proposes.
3. Click **Schedule**.

Should Claude not suggest a schedule, open **Scheduled**, choose **New task**, and then choose **Create with Claude**. After the task exists, open it and look at its approval mode, since a new scheduled task may be set to act without asking.

**Using the result**

Each run is meant to produce slides with a week-over-week comparison for three channels, a report label on every number, and a statement of what the data leaves unexplained. Before the growth meeting, check those numbers against the reports. The labels tell you which report to open for each figure.